Running out of output tokens is fatal for a tool call and tolerable for prose. If the limit strikes while Claude is writing tool arguments, those arguments are incomplete, and a streaming TypeScript loop over the beta tool runner should raise an error and rethrow it without re-issuing the turn. If the limit strikes during a text-only answer, the runner simply finishes and hands back the shortened text as its final message. Both endings report the same `stop_reason`, `max_tokens`, so the presence of a `tool_use` block in `message.content` is what separates them.